# Case study: the reviewer agent that kept reading old notes

A team ran two Claude Managed Agents sessions in separate self-hosted sandboxes, using the beta support for memory stores. A drafting agent saved style notes to a shared store, and a reviewing agent read them. The reviewer often worked from outdated notes, and the delay varied from run to run.

The engineers first assumed that the worker refreshes memory every 15 seconds. That number is the default *minimum* spacing between syncs, not a schedule. The worker considers syncing only after a call to a tool that runs in the sandbox, whether `bash`, `read` or a custom tool, and the call needn't involve memory. If the interval has elapsed, it uploads the agent's changed files and writes the store's changed memories to disk.

A note therefore needed two syncs to travel: the drafter's upload, then the reviewer's download. Since both depend on tool activity, the wait has no fixed length.

Idle periods explained the worst cases. When a session goes idle, an SDK worker uploads changed files immediately but downloads nothing and deletes nothing. Without tool calls, the next event is the final sync, which runs when the session ends or has been idle for the worker's idle limit (60 seconds by default, and adjustable). The worker then removes the store directories it created.

The team lowered the interval on its TypeScript `EnvironmentWorker` by setting `memorySyncIntervalMs` to `10_000`. The same ten seconds is `memory_sync_interval=10` in Python and `10 * time.Second` for `MemorySyncInterval` in Go, and no worker accepts less than 5 seconds. The change narrowed the stale window for busy sessions in exchange for more memory store requests. It didn't make an idle session download anything.